**We just signed up for Claude Enterprise and I've been put in charge of the rollout. Is there a recommended order for doing things, or can I just invite everyone and sort out the settings later?**

Hold off on the invitations. The Claude Enterprise Administrator Guide breaks a deployment into four phases, in this order:

1. Technical Setup
2. Change Management & Launch
3. Enablement & Training
4. Scaling Adoption

The technical configuration steps in the first phase should be finished before you launch Claude to your organization. That phase covers work such as single sign-on, user provisioning, security review, and seat configuration for Claude Code. Once those are done, you move on to the launch itself, then training, then growing adoption.